**Q: A friend showed me how she clicks the plus button in a Claude chat and pulls in a repo. I click the same button and there's no GitHub option anywhere. What am I missing?**

Most likely your GitHub account isn't connected to Claude yet. The **+** menu in a Claude chat shows **Add from GitHub** only after that connection is made. To fix it:

1. Go to the GitHub integration's page at https://claude.ai/customize/connectors/integration-github.
2. Select **Connect** or **Add**, whichever the page shows for GitHub.
3. Open the **+** menu in the chat again.

On Team and Enterprise plans there is one more condition: GitHub must be turned on for your organization before you can connect. If the page won't open or won't let you connect, ask someone who manages your organization's settings to turn it on in **Organization settings > Connectors**.